**Q: I've been staring at this for an hour. The Claude API gives me `user_profile_not_found`, but my request doesn't contain a profile ID anywhere. How can that happen?**

A request can depend on a user profile, the record of an end customer that your platform serves, in two ways. It can name the profile by ID, or it can name a resource that is bound to the profile, such as an External Key. With no ID in your request, look at the resources that it names.

The Claude API returns `user_profile_not_found` with HTTP status 400 when the profile that the request depends on does not exist in the organization or is no longer active. A profile that was once active can therefore produce this error too.